A meal-planning app stores each subscription tier's allowance for agent work as a decimal dollar value: 1.25 for the basic tier and 5.00 for the family tier. The developer plans to copy those floats straight into the request that starts a planning session.

Claude Managed Agents (beta) expects a different format. A session budget caps spending through `max_list_cost`, whose `amount` is a whole number of US cents written as a string. The basic tier becomes `"125"` ($1.25) and the family tier becomes `"500"` ($5). Sending `"5"` would mean five cents. The API takes a string instead of a number so that no floating-point rounding is ever applied.

```python
family_session = client.beta.sessions.create(
    agent=agent.id,
    environment_id=environment.id,
    budget={
        "type": "limit",
        "max_list_cost": {"amount": "500", "currency": "USD"},  # $5
    },
)
```

Storing the tiers as integer cents keeps this Python code free of decimal conversion.